# A planning conversation about an overnight reporting pipeline

Two engineers are planning a job that answers questions about exported data files with the Claude API. Nobody reads the results until the following evening.

**Priya:** The draft turns on fast mode so that the job finishes early.

**Marcus:** Fast mode delivers up to 2.5x higher output tokens per second at the same quality, but it doubles the standard token prices. No one is waiting on this job.

**Priya:** What fits work that can wait?

**Marcus:** The Batch API. It takes 50% off with no quality cost, and results arrive within 24 hours. We have that long.

**Priya:** The draft also pastes each file into the prompt.

**Marcus:** Handle the files through code execution, so that Claude works on the data with code. Anthropic tried that on a data task of 25 questions. It saved 92%, ran faster, and got 25 of 25 right where the other approach got 7. That saving was measured with prompt caching off, so we should measure ours with our own settings.

**Priya:** The quarterly run is bigger than one context window. Does an orchestrator help, with one model delegating parts to subagents?

**Marcus:** That is the case where it paid off in Anthropic's tests. Subagents on the next model down, up to 25 at a time, cost about a third less than the orchestrator's model alone at its default effort, and quality showed no measurable loss on that work. The measured pairing was Claude Opus 5.5 with Claude Sonnet 5.5 subagents on a defect-search benchmark.

**Priya:** And for the routine nightly run?

**Marcus:** For routine work we measure first, on accuracy as well as cost, before adding subagents.